**Q: My manager wants usage and cost by person. I assumed `analytics.users.list` was the only user-level call. Is there something better?**

There are dedicated user-level usage and cost reports. In the Anthropic TypeScript SDK they are beta methods under `client.beta.organization.analytics`:

```ts
const usageByUser = await client.beta.organization.analytics.userUsageReport.list({ ...params });
const costByUser = await client.beta.organization.analytics.userCostReport.list({ ...params });
```

For usage, `userUsageReport.list` calls GET /v1/organizations/analytics/user_usage_report, with `BetaAnalyticsUsageUsersItemsReportPageCursor` as its return type. For cost, `userCostReport.list` calls GET /v1/organizations/analytics/user_cost_report, with `BetaAnalyticsCostUsersItemsReportPageCursor` as its return type. The `users.list` method you found is separate and returns `BetaAnalyticsUserActivitiesPageCursor`.